`admin`, `developer` and `user` are the three roles available to a signed-in caller on a self-hosted Claude Managed Agents server. The role comes from the matching entry of `auth.issuers`, the list of accepted OpenID Connect issuers. An entry assigns roles with `roles`, a list of `group` and `role` pairs, with `default_role`, or with both. Neither field has a default, so at least one must be set. Use `default_role` only if everyone who can get a token for the entry's audience should have access.

```yaml
roles:
  - group: platform-ops
    role: admin
  - group: agent-builders
    role: developer
```